`vocal-remover` is one of the two components included in Vocal Remover, the Claude marketplace plugin by MegaScenes. Its description says to use it "whenever the person asks for the vocals to be removed from a song, a karaoke or instrumental version, an a cappella, or a song split into stems." The result is delivered as a finished file.